Site-level permissions in Claude in Chrome let Claude work on specific domains without asking for approval again and again. A user can grant them for websites that they trust. Whether Claude asks for permission before it visits a new site at all depends on the user's permission mode, so the behavior is not the same for everyone. Claude in Chrome is the browser extension offered to paid plan subscribers.